**Q: After I added a custom Guzzle client to a `createStream()` call in PHP, Claude's text stopped trickling in and now shows up all at once. Why did streaming break?**

Your Guzzle client most likely lacks `'stream' => true`. Without it, nothing arrives until the whole response has, and the timeout limits the entire stream instead of just the wait for it to start. The key matters too. In the Claude API PHP SDK, a per-request timeout on `createStream()` goes under `'streamingTransporter'`, because `'transporter'` is ignored there. Pass this array as `requestOptions:` on the call:

```php
use GuzzleHttp\Client as GuzzleClient;

$options = [
    'streamingTransporter' => new GuzzleClient(['timeout' => 5.0, 'stream' => true]),
];
```

With that setup, the five seconds limit only the wait for the response to start. Add `'read_timeout'` to the Guzzle client if you also want to limit a stall mid-stream.